**Q: My understanding is that I can now get a design from Claude in an ordinary chat, without opening a separate tool. Is that right?**

Yes, provided you are on a paid plan. A September 2026 update from Anthropic said that Claude Design now works inside any conversation with Claude, including Claude Code and the Artifacts tab. The update described this as a beta on paid plans. It also said that slide decks have their own starting point, called Claude Slides. Anthropic added this update to the top of its article "Claude Design now stays on brand for daily work."